Applying `anthropic_beta_claude_tag_slack_workspace`, a resource of the Anthropic Terraform provider, normally clears stored Slack workspace settings that `settings` leaves out, but the API does not always allow it. The API can refuse to clear `guest_policy`, and it refuses to clear an `environment_id` that names a restricted runner pool. In either case the apply fails and changes nothing. The documented fix is to add the stored value to `settings`.